# Worked Scenario: Investigating a Failed Nightly Run in Claude Managed Agents

An engineer maintains a Claude Managed Agents deployment that runs on a schedule and calls a third-party inventory service. One night the run fails. Three capabilities added on June 30, 2026 shape the investigation.

**Finding out.** The team runs no polling loop. Webhooks for Claude Managed Agents were extended that day to the agent, deployment, and deployment run lifecycle, and a failed scheduled run is one of the situations that a receiver can react to. The same coverage includes a paused deployment and a newly published agent version, so the engineer checks whether either came first.

**Browsing sessions.** The engineer pages through `GET /v1/sessions` and goes one page too far. Since the June 30 change, the response has carried a `prev_page` cursor alongside `next_page`. Passing that cursor as the `page` parameter returns the previous page, with no need to start over:

```
GET /v1/sessions?page=<prev_page cursor>
```

**Checking the credential.** The inventory service rejected the agent's call as unauthenticated. The service's key is stored in a vault as an environment variable credential, whose value is substituted at egress into the agent's outbound request. The service reads its key from the request body. Vaults gained an `injection_location` setting on environment variable credentials, and it controls whether substitution happens in the outbound request headers, in the request body, or in both. The engineer finds the credential limited to headers and changes the setting so that it covers the body.